Before connecting a GitHub repository's CI to the Claude API with short-lived tokens, look up your Anthropic organization ID at `platform.claude.com/settings/organization`, the Organization page of the Claude Console. Confirm that your Console access allows creating three kinds of resources: federation rules, federation issuers and service accounts. Check too that you can change the repository's workflow files and grant `id-token: write`. These items are required to set up Workload Identity Federation with GitHub Actions.